**Creating or replacing a whole file in Claude Code**

Shift-JIS text is one example of a file that Claude Code may decline to overwrite, because some files that aren't UTF-8 are refused. The refusal comes from the tool responsible for producing complete files, whether by creating a new one or by replacing an existing one with the full content Claude provides. That built-in tool is named Write.